**The `bash_code_execution_tool_result` block**

`bash_code_execution_tool_result` is an input block of the Claude API's beta Messages API that requires `content` and `tool_use_id` and accepts optional `cache_control`. On success, `content` is a `bash_code_execution_result` with `stdout`, `stderr`, a numeric `return_code` and its own `content` array. The entries of that inner array have type `bash_code_execution_output`, and each one carries a `file_id`.

```json
{
  "type": "bash_code_execution_tool_result",
  "tool_use_id": "srvtoolu_abc123",
  "content": {
    "type": "bash_code_execution_result",
    "stdout": "done\n",
    "stderr": "",
    "return_code": 0,
    "content": [{"type": "bash_code_execution_output", "file_id": "<file id>"}]
  }
}
```